**Turning on server evaluation for a single Managed Agents tool**

Server evaluation of tool calls in Claude Managed Agents can cover one tool or a whole set. For one tool, put the policy on that tool's entry in the toolset's `configs` array; for the whole set, put it in `default_config`. Both placements work on `agent_toolset_20260401` and on an `mcp_toolset`, and a custom tool can carry the policy too. The policy is named `auto`. This `configs` entry applies it to `bash` alone:

```json
{ "name": "bash", "permission_policy": { "type": "auto" } }
```